**Q: Programmatic tool calling, C#. Got `CodeExecutionTool20260120`. Anything else, and is it the `Beta`-prefixed stuff?**

Two more types matter, `ToolResultBlockParam` and `ContentBlockParam`, and neither carries a `Beta` prefix. Programmatic tool calling is a non-beta feature in the Claude API C# SDK, so its three key types are `CodeExecutionTool20260120`, `ToolResultBlockParam` and `ContentBlockParam`, all used with `client.Messages.*`. The import for non-beta request and response types is:

```csharp
using Anthropic.Models.Messages;
```

`MessageCreateParams` is defined in both that namespace and `Anthropic.Models.Beta.Messages`, so make sure you build the request with the non-beta one.